`/math-proof:siege`, the multi-agent skill of the math-proof plugin, builds a refutation attempt into its escalated waves. In the first round a missing statement is posed (the single unproved step in the judge's chain to the goal), and again whenever its wording has changed, one query tries to REFUTE it exactly as stated. The worker may do so by an explicit construction or by deriving from the statement something known to be false.